**Q: Does the `workflow_run.created` event mean a Claude Managed Agents run is parked and waiting for my go-ahead?**

No, that event isn't a request for approval. With dynamic workflows (beta), the agent writes a workflow, which is a program that runs many agents, and starts the run in that same turn. No approval step sits between the two. `workflow_run.created` reports the run's name, description, and phases as it starts.

If you want to see the plan before anything executes, put that in your instructions: have the agent describe the run it intends and wait until you approve. Should a run begin without your approval anyway, ask the agent to stop it.